Programmers at a film festival asked for one schedule file per screening room, yet their Go tool keeps only the first one that Claude writes. The code stored a single id in a string variable and ignored the rest.

With the Claude API's code execution tool, every file that Claude generates has its own `FileID`. The Anthropic Go SDK pattern has two passes. While reading the response, append each `output.FileID` to a slice declared as `var fileIDs []string`. Afterwards, loop over the slice, download each file, create a local file named after the id, copy the body into it, and close both ends.

```go
for _, id := range fileIDs {
    file, err := client.Files.Download(ctx, id, anthropic.FileDownloadParams{})
    if err != nil {
        log.Fatal(err)
    }
    out, err := os.Create(id)
    if err != nil {
        log.Fatal(err)
    }
    if _, err := io.Copy(out, file.Body); err != nil {
        log.Fatal(err)
    }
    file.Body.Close()
    if err := out.Close(); err != nil {
        log.Fatal(err)
    }
}
```